**Using a remote MCP server's tools with no client to run**

A team may want Claude to call tools that already live on a remote MCP server, while avoiding the job of operating its own MCP client. Claude Platform can make the connection between Claude and that server so the tools become callable. The feature to reach for in this case is the MCP connector.